While building a mock job-interview coach in TypeScript, a developer writes a helper that drops interviewer notes into the chat array wherever it happens to be called: sometimes at the very start, sometimes just before the candidate's next answer.

On the Claude API those notes are mid-conversation system messages (`role: "system"` entries in `messages`, accepted only by some models), and their position is restricted. The entry before one must be a user message, or an `assistant` message that ends in server-tool use, so `messages[0]` is ruled out. After it comes either an `assistant` turn or the end of the array. A user message straight after it is invalid.

The helper should therefore add the note after the candidate's answer:

```typescript
messages: [
  ...history,
  { role: "user", content: candidateAnswer },
  { role: "system", content: "Move on to salary questions." },
],
```

Instructions needed from the first turn go in the top-level `system` field.